**How can my Zoom App tell whether it's open inside a meeting, a webinar, or just the main Zoom window?**

Read `runningContext` on the object that `zoomSdk.config()` returns. The zoom-apps-sdk skill in the partner-built Zoom plugin (Anthropic's knowledge-work-plugins repository) describes it as the value that names the Zoom surface your app is running in.

```javascript
const configResponse = await zoomSdk.config({
  capabilities: ['getMeetingContext', 'getUserContext'],
  version: '0.16'
});
console.log('Running context:', configResponse.runningContext);
```

For your three cases, `inMeeting` means the meeting sidebar, which is the most common context and has the full meeting APIs. A value of `inWebinar` means the webinar sidebar, for a host or panelist, with both meeting and webinar APIs. The main window reports `inMainClient`, the main client panel on the Home tab, where no meeting context APIs are available.